Token consumption at a news aggregation service jumped last week, and Dele, the on-call engineer, cannot tell where it came from. Several apps call the Claude API with their own keys, in different workspaces and on different models, and his own logs record only one total.

Usage tracking in the Claude Usage & Cost Admin API addresses this. It monitors token consumption by kind: uncached input, output, cache creation and cache reads. It tracks usage across models, workspaces and API keys, which are exactly the dimensions Dele needs to narrow down the jump. It also supports analysis of cache efficiency and of server tool usage, such as web search requests.

Dele would obtain an Admin API key (`sk-ant-admin...`) from the Claude Console and query the Messages Usage API, the endpoint `usage_report/messages`, which returns token-level data with flexible grouping.